Remembering to come back is the hard part of a course taken one short module a day. A weekday reminder tied to a usually quiet 10-minute slot handles that, and a skipped day just means resuming from the last stopping point. Setting this up is the 2-minute exercise that opens Claude Academy's AI Fluency for Scientists (beta), titled "Set a daily reminder."